After deciding how to answer a contractor's demand, Beatriz, who manages disputes for an energy company, wants to be sure none of the first follow-up tasks has been missed. The triage file written by `/demand-received`, a skill in the litigation-legal plugin of Anthropic's claude-for-legal repository, ends with an immediate-actions checklist of five items:

```markdown
- [ ] Legal hold issued — [yes/no] — if no, run `/legal-hold [slug] --issue`
- [ ] Matter created in log — [yes/no/TBD]
- [ ] Counsel assigned — [who]
- [ ] Insurance tendered — [yes/no/N-A]
- [ ] Internal escalation (GC/CFO/business lead) — [who/when]
```

From it she can see whether a legal hold went out, whether a matter exists in the log, which counsel is assigned, whether insurance was tendered, and who escalates internally to the GC, CFO or business lead and when. If the hold line says no, she runs the command shown, using the demand's slug.